**`BetaMemoryTool20250818Command.Command` and `TextBlock.Type` in C# SDK v13**

`BetaMemoryTool20250818Command.Command` identifies the variant of its union class, the job that `Type` does on most unions in the Claude API C# SDK. A few unions are told apart by `Name` or `Command` like this, and in v13 those properties change from `JsonElement` to `ApiEnum<string, T>`, where `T` is an enum with one member per variant. `TextBlock.Type` does not change. `TextBlock` is a variant class, not a union, and the `Type` of a variant class is still a `JsonElement`.